**First question when you need a project ID: which kind of project?**

An integration that labels claude.ai projects with cost codes has to bring its own project IDs, and the place to get one differs between two kinds of project. Work out first whether the project is a classic one or belongs to the new projects experience. This step is needed because the project tag endpoints, part of the beta Admin API for Claude Enterprise organizations, don't list projects.